An error tracker for a course-authoring platform shows a `ValueError` from the job that asks Claude for an entire semester workbook in one reply. The job's handlers look for API errors, so the instructor-facing page simply crashed.

This exception comes from the Anthropic Python SDK. It raises a `ValueError` when a non-streaming request, one that waits for the complete message, is expected to take longer than approximately 10 minutes. Two changes disable the error:

- Pass `stream=True` to `client.messages.create()`.
- Override the `timeout` option, either on the client with `Anthropic(timeout=...)` or on the request with `client.with_options(timeout=...)`.

Streaming is the one to consider first for a workbook. A longer `timeout` silences the error, but a large `max_tokens` value without streaming stays exposed to networks that might drop idle connections, which can make the request fail or time out with no response.